When `/fast on` is rejected in Claude Code's VS Code extension, in a cloud session or in non-interactive mode, with a message that your organization has disabled fast mode, one cause is a managed setting that requires fast mode to be turned on session by session. Under it, the command is refused everywhere except interactive terminal sessions. That key is `fastModePerSessionOptIn`, and Owners on Team or Enterprise plans can roll it out to the whole organization with server-managed settings.